One person often carries several beliefs about AI at the same moment and shifts between them as time passes. The technology itself changes quickly too, so any list of such beliefs has to stay open to revision. Claude Academy takes both points into account in "Building AI-fluent organizations," the tutorial that identifies seven mindsets for leaders to look for and asks them to treat the seven as a working list.